Marking an end customer as suspended from Python means setting `account_status` to `"suspended"` inside `external_user_details` on their Claude Platform user profile. A metadata key such as `trial_cohort` can be deleted in the same step by mapping it to an empty string.

```python
client = anthropic.Anthropic()

profile = client.user_profiles.update(
    profile_id,
    external_user_details={"account_status": "suspended"},
    metadata={"trial_cohort": ""},
)
```

The variable `profile_id` is the profile's `uprof_` ID and goes first. In the Anthropic Python SDK, the method doing this work is `client.user_profiles.update()`.